`tool_use_id` became part of two Claude Code OpenTelemetry events, `tool_result` and `tool_decision`, in version 2.1.119 (April 23, 2026). The same release added a second attribute, `tool_input_size_bytes`, to `tool_result`. After the update, `tool_result` carried both new attributes, while the change to `tool_decision` consisted of `tool_use_id` alone.